# How to switch all Zoom AI Companion features on or off with the Windows Meeting SDK

AI Companion is Zoom's set of AI-powered meeting features, including Smart Summary and AI Query. The partner-built Zoom plugin in Anthropic's knowledge-work-plugins repository documents how to control all of them at once through `IMeetingAICompanionController`, the object that provides global AI Companion controls in the Zoom Meeting SDK for Windows.

**Step 1. Get the controller** from the meeting service.

```cpp
IMeetingAICompanionController* aiCtrl = meetingService->GetMeetingAICompanionController();
```

**Step 2. Turn everything off.** Two checks come first: whether the operation is supported, and whether it can be done. The bool passed to `TurnOffAllAICompanions` decides whether meeting assets are kept or deleted.

```cpp
if (aiCtrl->IsTurnoffAllAICompanionsSupported()) {
    if (aiCtrl->CanTurnOffAllAICompanions()) {
        bool deleteAssets = false;  // Keep or delete meeting assets
        aiCtrl->TurnOffAllAICompanions(deleteAssets);
    }
}
```

**Step 3. Turn everything on.** The same pair of checks applies, but `TurnOnAllAICompanions()` takes no arguments.

```cpp
if (aiCtrl->IsTurnOnAllAICompanionsSupported()) {
    if (aiCtrl->CanTurnOnAllAICompanions()) {
        aiCtrl->TurnOnAllAICompanions();
    }
}
```

**Step 4. Ask the host when the user is not the host.** Non-host users send a request through the same controller, and each request method is guarded by a single check.

```cpp
if (aiCtrl->CanRequestTurnoffAllAICompanions()) {
    aiCtrl->RequestTurnoffAllAICompanions();
}

if (aiCtrl->CanRequestTurnOnAllAICompanions()) {
    aiCtrl->RequestTurnOnAllAICompanions();
}
```

The capitalization of "off" varies between these method names. It is lowercase in `IsTurnoffAllAICompanionsSupported`, `CanRequestTurnoffAllAICompanions` and `RequestTurnoffAllAICompanions`, and uppercase in `CanTurnOffAllAICompanions` and `TurnOffAllAICompanions`.